The head of research operations at a biotech company wants to know which parts of a project, from first reading to final paperwork, an AI tool from Anthropic could help with, and which tool fits where.

Anthropic's Claude Science product guide sorts its function and workflow use cases along the research lifecycle in three stages. "Discover and plan" covers early work such as literature review and experiment design. "Analyze" covers end-to-end pipelines such as genomics and proteomics. "Polish and publish" covers figures, methods sections and manuscripts.

A further category, adjacent document and regulatory work, belongs to other Claude surfaces, Cowork and Microsoft 365. The guide says they pick up the document load once results leave the lab, with qualified human review before anything enters a regulated record. Her map therefore has three stages for Claude Science and one neighboring category.